An engineer on a freight-quoting tool lists many mixes of Claude model, effort level and thinking setting to test for speed. His spreadsheet prices each one by copying the current setup's token counts, and he doubts the totals.

In a measured latency search, where such mixes are called configurations and are weighed on an eval, each configuration other than the current setup gets its own small check that the Claude API accepts it. He sends about twenty requests, spread over his task types. He reads them for three things only: acceptance, tokens and seconds. The price of that configuration comes from those readings.

His plan then says which limit binds, dollars or minutes. As each stage of the search finishes, he re-prices the plan from what that stage really cost.